The pitch-deck skill in Anthropic's anthropics/financial-services repository, which fills investment banking PowerPoint templates with data, links slide text to footnotes by a strict rule. Every superscript number in a slide body (¹, ², ³) must have a corresponding entry in the footnote's Notes line, which holds numbered notes in the form `Notes: (1) [First note]; (2) [Second note].` The skill also requires that all source citations be included in footnotes.